Pricing at 1.1x carries over into capacity accounting on the Claude API. For an organization with an existing Priority Tier commitment (the legacy prioritized tier, no longer sold), a request to a Claude 4.6 or later model with 3,000 ordinary input tokens and 500 output tokens can use 3,300 tokens of input capacity and 550 of output capacity. That happens when the request asks for US-only inference with `inference_geo: "us"`. Capacity drawdown follows relative pricing, so both directions count 1.1 tokens per token.